Five client calls are stacked on a senior advisor's Thursday. Before each one he would normally rebuild context from three systems, and after each one he owes notes, an email and a list of tasks.

Two skills in Anthropic's Claude for Financial Advisors plugin, a single-install bundle of advisor skills and connectors, cover each side of the meeting. Pre-meeting prep consolidates information from connected systems, including the client's holdings, recent account activity and open items from prior meetings, into a single brief for the advisor to review. He can walk in ready to talk about that client's specific situation.

Post-meeting notes and follow-up works from the meeting transcript. It turns that transcript into a client summary, a recap email and CRM tasks in one pass, instead of the advisor doing each by hand after the call.